**My "agent is busy" light stays on because of tasks that aren't real work. One is a live-update watcher the user requested, so surely that one should count?**

It shouldn't. In the TypeScript Agent SDK, task messages such as `task_started` can carry an `ambient` field, which is `true` when the task isn't part of the session's work. That covers tasks Claude Code runs for its own operation, and it covers live-update watchers too, even the ones a user asked for. Leave every task with `ambient: true` out of your activity indicators. The field is optional and requires Agent SDK v0.3.247 or later.